The `supplier-quote-request` skill (Claude for Manufacturing plugin) sets two limits on how supplier bids are used. If the buyer asks to tell a supplier what a competitor bid, Claude drafts the chase email without that information and says why. The skill treats this as the same leak as revealing the incumbent supplier's price. Second, when bids arrive in two currencies, Claude performs no conversion, and those bids are not ranked against each other.